Older seat-based Claude Enterprise plans, which use Standard and Premium seats, put a usage limit on each seat. The current usage-based Enterprise plan has no per-seat usage limits and no included token allowance. Its seat fee covers access only, while all usage across Claude, Claude Code and Cowork is billed separately at standard API rates. An organization on Standard and Premium seats cannot continue with that model past its next contract renewal.